# Pull request description: move model calls to Amazon Bedrock with global inference profiles

**Summary.** Our self-hosted Claude Managed Agents server currently calls the Claude API. This change sends its model calls to Amazon Bedrock.

```yaml
inference:
  provider: bedrock
  region: us-east-1
  model_id_prefix: global.anthropic.
  model_id_overrides:
    claude-opus-5-6: us.anthropic.claude-opus-5-6
```

**Why the prefix is set.** Without `model_id_prefix`, the server adds `us.anthropic.` ahead of each model ID, producing the name of a cross-region inference profile. We want the `global.anthropic.` family of profiles, so the line is uncommented.

**Why there is an override.** `model_id_overrides` maps a Claude API model ID to the ID our cloud account uses, and the two must refer to the same model. Our account has `claude-opus-5-6` as `us.anthropic.claude-opus-5-6`. The setting is not specific to Bedrock. Microsoft Foundry uses it when a deployment's name differs from the model ID (`claude-opus-5-6: team-a-opus`), and Google Cloud has it too (`claude-haiku-4-5: claude-haiku-4-5@20251001`).

**Before merging**

- [ ] Feature support by inference provider has been compared with our agents. Some tools and agent settings depend on the provider, and this check has to come before the choice is final.
- [ ] Every model that our agents use is enabled in the AWS account.
- [ ] The AWS identity that signs the server's calls has `bedrock:InvokeModel` and `bedrock:InvokeModelWithResponseStream`.
- [ ] Those two permissions cover the models and the inference profiles in use, which here means profiles from both families.
- [ ] The identity has `bedrock:ListFoundationModels` and `bedrock:ListInferenceProfiles` on `*`, since this change leaves `inference.list_models` alone.